A hazardous-shipment labeling tool asks for JSON that matches a schema and names two backup models. Sometimes it receives a plain refusal with no backup tried, and sometimes its stream contains half an object followed by a whole one.

Both symptoms come from combining structured outputs with server-side fallback, the Claude API beta behind the `fallbacks` field. The API can accept a schema that it can't enforce on a fallback model. In that case no attempt runs on that model or on any later entry, and the refusal is what comes back. A request with a schema might get no fallback, so the tool has to handle refusals.

The half object appears when a refusal lands partway through a stream: unfinished JSON can come before the `fallback` block. The parser should read the last `text` block and not join all of them together.